Large frames of raw data can overflow the stack in a bot built on the Zoom Meeting SDK for Linux. To prevent that, the Zoom plugin's `meeting-sdk/linux` skill advises putting raw data in heap memory mode every time. The setting lives in the SDK's initialization parameters under `init_params.rawdataOpts` and is made separately for audio, video and share data, with each of the three memory mode fields receiving `ZoomSDKRawDataMemoryModeHeap`.

```cpp
InitParam init_params;
init_params.rawdataOpts.audioRawDataMemoryMode = ZoomSDKRawDataMemoryModeHeap;
init_params.rawdataOpts.videoRawDataMemoryMode = ZoomSDKRawDataMemoryModeHeap;
init_params.rawdataOpts.shareRawDataMemoryMode = ZoomSDKRawDataMemoryModeHeap;
```